After shipping a release, a mobile developer named Kofi tidied his Claude Code conversations in VS Code by putting the finished ones away. A bug report then sends him back to one of them. He types a follow-up question there and wonders whether the conversation will stay out of sight or whether he must restore it by hand.

Sending the message is enough. Claude Code 2.1.336 changed the VS Code extension so that archived local sessions return to the session list when the user sends a message in them. Kofi's follow-up brings the conversation back among the sessions he sees in that list.

The change is stated for local sessions, and the trigger it names is sending a message. If Kofi writes in an archived local session, he should expect to find it in the session list again afterward.